**There seem to be three ways to deal with a refused request on Claude Platform. Quick rule for picking one?**

Decide by who should do the retry.

- **The API.** Server-side fallback (beta `server-side-fallback-2026-07-01`, Messages API only) reruns the request on another model within the same call. Pick it when a single request should produce an answer even after a decline, or when you call over HTTP or from a language that has no SDK.
- **The SDK.** Client-side fallback fits when you want the SDK to retry, or when server-side fallback isn't available for your model or platform.
- **Your code.** Retry the refused request on another model yourself when your app's logic determines which model to use.

A request can't combine the server-side `fallbacks` field with the client-side fallback middleware.